No admin remembers making an exception, yet an API key can still remove members through the Claude Admin API. A possible explanation is that Anthropic enabled the exception for some organizations to avoid breaking scripts they already ran. In that state, a leaked key could change who has access just as the legitimate script can. Look at the Security page in the Claude Console, work out whether anything still depends on the exception, and if nothing does, switch off **Allow API keys to perform sensitive actions**.